Anthropic's Python SDK creates a Message Batch, a group of Claude Messages requests processed asynchronously, through `client.messages.batches.create`. Each entry is a `Request` whose `params` value is a `MessageCreateParamsNonStreaming`. The two types live in different modules, as the imports in this two-request example for Claude Opus 5.6 show:

```python
import anthropic
from anthropic.types.message_create_params import MessageCreateParamsNonStreaming
from anthropic.types.messages.batch_create_params import Request

client = anthropic.Anthropic()

message_batch = client.messages.batches.create(
    requests=[
        Request(
            custom_id="my-first-request",
            params=MessageCreateParamsNonStreaming(
                model="claude-opus-5-6",
                max_tokens=1024,
                messages=[{"role": "user", "content": "Hello, world"}],
            ),
        ),
        Request(
            custom_id="my-second-request",
            params=MessageCreateParamsNonStreaming(
                model="claude-opus-5-6",
                max_tokens=1024,
                messages=[{"role": "user", "content": "Hi again, friend"}],
            ),
        ),
    ]
)

print(message_batch)
```